**One C# codebase, deployed to several clouds. How do we decide between the `Fallbacks` parameter and the refusal handler?**

Decide by platform. Both mechanisms let another model serve a request that Claude refused.

| Where the request runs | Mechanism in the Anthropic C# SDK |
|---|---|
| Claude API, or Claude Models on Google Cloud (Anthropic managed) | Server-side `Fallbacks` parameter (beta), in the `"default"` or array form |
| Any other platform | `BetaRefusalFallbackHandler` in the `Handlers` of that platform's client |

Switching from the `"default"` form to the array form doesn't widen platform coverage, because both are documented only for the two platforms in the first row.

One exception applies to the second row: a `claude-sonnet-5-5` request that sends `between_tools` can't use the handler.